**Three places an eval value can land in HTML**

A value from an eval run can end up in visible text, in an attribute, or in JSON inside a `<script>` block. For pages hand-written around `claude-api` skill evals and hillclimbs, text and attributes are both covered by one escape function that the generator script applies to all values. In the JSON case, `<` is written as `\u003c`, and `innerHTML` is never used for rendering; `textContent` is used instead. The single-function pattern can be seen in `build-report-lite.mjs`.

```json
{"content": "\u003cb>bold\u003c/b>"}
```